An appliance-parts shop runs a general chat assistant and a separate repair specialist, each with its own prompt and tools. When a customer's dishwasher question turns technical, the developer wants to copy Claude's earlier reasoning into the specialist's chat so that nothing has to be worked out twice.

The Claude API does not support that transfer on models with preserved thinking, such as Claude Opus 5.6. Thinking blocks cannot be carried into a conversation whose history differs from the one that produced them, and the specialist's chat has a different history.

The handoff should use a summary. The app opens the specialist conversation with an account of what is known so far, such as the dishwasher model, the symptoms, and the parts already ruled out, and leaves the old thinking blocks in the original conversation.